**Q: Our docs always drift from the code. Is there an agent pattern for that?**

Anthropic's guide "Scaling agentic coding across your organization" (insights as of August 2025) describes one and names it a "continuous documentation engine." The term refers to an agent that monitors code changes, understands architectural decisions, and automatically updates technical documentation. According to the guide, these agents can keep API documentation, system diagrams, and runbooks in sync with the actual implementation.

The guide presents this as something a team develops for itself. It appears among five examples of specialized agents built on top of agentic coding platforms like the Claude Code SDK.